**Q: Hook script in my Claude Code plugin can't be found. How do I debug the path?**

Anthropic's plugin-structure skill (plugin-dev plugin) gives four steps for path resolution errors:

1. Replace all hardcoded paths with `${CLAUDE_PLUGIN_ROOT}`, the environment variable used for path references inside a plugin.
2. Verify that paths in the manifest, `.claude-plugin/plugin.json`, are relative and start with `./`.
3. Check that the referenced files exist at the specified paths.
4. Test the variable from inside a hook script:

```bash
echo $CLAUDE_PLUGIN_ROOT
```

A hook command written portably looks like this:

```json
"command": "bash ${CLAUDE_PLUGIN_ROOT}/hooks/scripts/validate.sh"
```